**Where in the Claude Platform docs is the Claude Fable 5.1 system prompt filed? I dug through prompt engineering and came up empty.**

Look in the release notes instead. The published prompt sits in their system-prompts area:

https://platform.claude.com/docs/en/release-notes/system-prompts/claude-fable-5-1

The path runs `release-notes`, then `system-prompts`, then the model ID `claude-fable-5-1`. That page shows the system prompt that Claude Fable 5.1 uses on claude.ai and in the Claude apps.

The prompt engineering area holds something else for this model: "Prompting Claude Fable 5.1", which is model-specific guidance for long-horizon and agentic work, at https://platform.claude.com/docs/en/build-with-claude/prompt-engineering/prompting-claude-fable-5-1.